An administrator of self-hosted Claude Managed Agents may want the checks that review agent sessions for risks to pause agents without a manual step. That behavior is enabled from the console's **Risk detection** page. The administrator clicks **More actions**, switches on the option, and confirms the choice. The option is named **Auto-pause**.